# How to tune a classification schema on Claude Mythos 5.1 without recompiling it

On Claude Mythos 5.1, as on the other models numbered 5.5 or lower, the Claude API compiles a structured outputs schema into a grammar and caches it. This procedure keeps that cached grammar usable while you refine a support-ticket classifier.

```json
{
  "type": "object",
  "properties": {
    "queue": { "type": "string", "description": "Team that should handle the ticket" },
    "summary": { "type": "string", "description": "One sentence" }
  },
  "required": ["queue", "summary"],
  "additionalProperties": false
}
```

1. **Settle the structure first.** Adding a property such as `priority` alters the JSON schema structure, and that invalidates the grammar cache.
2. **Fix the tool list.** If the same request also uses tools, a different set of tools invalidates the cache as well, even when the schema above is untouched.
3. **Iterate on the wording.** Replace "One sentence" with "One sentence in the customer's own terms" as often as you like. A change confined to `description` fields doesn't invalidate anything.
4. **Skip any cache setup.** Caching is automatic. The grammar is kept for 24 hours after its latest use, so tuning sessions less than a day apart keep finding it.
5. **Leave thinking out of the schema design.** If the request uses thinking, the schema doesn't bind it on Claude Mythos 5.1. Grammar state resets between sections, so the thinking doesn't have to take the shape of the `queue` and `summary` object.